When Claude Code fails to connect to another session even though that session never exited, the step to take is to wait and have Claude retry at a later point. The error text for this combination of a refused connection and a session that hasn't ended is `that session has not exited, but the connection to it was refused`.